**The Pendo connector for Claude only exposes account-level info, right? Nothing about individual visitors?**

No, it covers visitors as well. The Pendo connector for Claude gives access to metadata for both visitors and accounts, where metadata means the descriptive information attached to each. Its scope also goes past metadata in two ways. You can query user behavior, and you can analyze pages, features, and events. The tool list has matching pairs for the two kinds of record: visitorMetadataSchema and visitorQuery on the visitor side, and accountMetadataSchema and accountQuery on the account side.